**What happens when one remote session's tags can't be read**

Suppose a Claude Enterprise export job requests a page of 100 remote sessions from the Claude Compliance API at `GET /v1/compliance/apps/sessions/remote`, and the user-set tags of a single session can't be read. The job does not receive the other 99 sessions in that response: the entire call fails. The status code is 503, and the right handling is to send the call again using backoff. The remote messages endpoint fails the same way when its session's tags are unreadable.